**Mid-conversation system messages don't turn on caching**

A mid-conversation system message is a `{"role": "system"}` entry appended to `messages` in the Claude Messages API, and it creates no prompt cache entry on its own. Caching happens only when the request includes `cache_control`, in one of two forms: the top-level automatic caching field, or an explicit breakpoint on a content block. A request with neither has no cache savings for the system message to preserve.